Amara, who manages accounts at a translation bureau, notices that the same client appears twice in her contact list. Other entries have blank fields, and several people are not attached to the firm that they work for. The records sit in the Zeeg CRM, the part of Zeeg that holds people and companies.

The `crm-hygiene` skill in the Zeeg plugin for Claude keeps that CRM clean. It works through the Zeeg MCP tools, provided by the Zeeg MCP server, and does three things. It finds people and companies that are duplicated or incomplete. It fills missing fields from booking and form context. It links people to their companies.

With the plugin added, Amara asks Claude to find the duplicate and incomplete entries, fill the gaps from booking and form context, and link each unattached person to the right company.